**The execution gate in the corporate-legal `/written-consent` skill**

A unanimous written consent is a document by which every member of a board or committee adopts resolutions in lieu of a meeting. The `/written-consent` skill, part of the corporate-legal plugin in Anthropic's claude-for-legal GitHub repository, drafts these documents. Between drafting and output it places a checkpoint, Step 4.5, which it calls the consequential-action gate.

At this point the skill instructs Claude to read `## Who's using this` in `~/.claude/plugins/config/claude-for-legal/corporate-legal/CLAUDE.md`. When the Role recorded there is Non-lawyer, Claude is to ask whether an attorney has reviewed the consent. The stated reason is that execution has legal consequences: the consent binds the entity and becomes a corporate record.

The gate blocks one thing only. Without an explicit yes, Claude is told not to produce the final signatory-ready version. Research, format extraction and a version marked DRAFT for attorney review remain permitted.

A user who answers no receives a brief to take to a lawyer, in five parts:

1. What the action is, meaning the resolution.
2. What the analysis found on state-law notice, the signature threshold and any flagged conflicts.
3. Open questions that were flagged for attorney verification.
4. What could go wrong.
5. What to ask the attorney.

Some users have no lawyer to bring the brief to. The skill directs anyone who needs an attorney, solicitor, barrister or other authorised legal professional to their professional regulator for a referral service. It names the state bar in the US, the SRA or Bar Standards Board in England & Wales, and the Law Society in Scotland, Northern Ireland, Ireland, Canada or Australia, with the jurisdiction's equivalent applying elsewhere.